**Converting a Slack discussion into something written up**

After a Slack conversation reaches a conclusion, someone often has to write it up. Claude can take the discussion and return a ticket, a reply that is ready to send, a status memo, a decision doc or a hosted web page. Linking Drive or an issue tracker to the channel is a choice, since the work runs with nothing connected. Claude Tag, the Slack form of Claude, lists this under the name "Turn threads into docs and tickets".